A helpdesk lead at a retail chain is nervous. His team has never rolled out the Claude Office add-in, and he fears that picking a small audience now will force a second upload when everyone else wants it.

Picking a small audience will not force one, since the user assignment can be changed later without redeploying. For a first deployment, the claude-for-msft-365-install setup wizard advises this order:

1. On the Users screen of the Microsoft 365 Admin Center, which appears after `manifest.xml` is uploaded, choose **Just me** or a pilot group.
2. Confirm that the add-in works for that audience.
3. Widen the assignment.

How far he widens depends on the configuration. **Entire organization** is fine when nothing varies per user. When per-user attributes were written to accounts, the assignment should match exactly those users, since everyone else would open the add-in with no config.